**Why a wildcard Snowflake host won't save in Claude Tag**

Entering `*.snowflakecomputing.com` as the host when connecting Snowflake to Claude Tag does not work, since no wildcard under `snowflakecomputing.com` can be saved. The wildcard pattern that an admin sees on the connect form is there purely as a hint. What the **Allowed websites** field needs is the actual host of the account, for example `yourorg-youraccount.snowflakecomputing.com`.